A legal operations director complains that the first-pass review left too many borderline documents marked as protected, which adds attorney hours. Why not drop the doubtful ones and produce them?

The privilege-log-review skill, in the litigation-legal plugin of Anthropic's claude-for-legal repository, keeps uncertain privilege designations on purpose, and its reasoning compares the two possible mistakes. Under-marking waives privilege, which the skill calls a one-way door. Over-marking is corrected by the attorney in review, a two-way door. Its instruction to Claude is "Prefer the recoverable error."

In practice, on any uncertain call Claude is told to leave the designation on and add a ⚠️ flag. If the attorney decides the document was never privileged, the marking can be removed during review. A privileged document that went unmarked offers no such correction, since the privilege has been waived.